**Chaining signature and provenance checks per digest**

For every digest reference `$REF` in a Claude Enterprise MCP tunnel release, the signature must pass, then the provenance, before anything prints; a failure exits the enclosing subshell. With cosign 3 or later, the loop body is:

```bash
cosign verify "$@" "$REF" > /dev/null &&
  cosign verify-attestation --type slsaprovenance1 "$@" "$REF" > /dev/null &&
  echo "Verified $REF" || exit 1
```

Both cosign calls read the signer's identity and issuer from `"$@"`, filled earlier in that subshell by `set --`:

```bash
set -- \
  --certificate-identity-regexp '^https://github\.com/anthropics/(mcp-gateway|tunnel)/\.github/workflows/publish\.yml@refs/heads/main$' \
  --certificate-oidc-issuer https://token.actions.githubusercontent.com
```